Roboflow's plugin for Claude, which links an AI agent to Roboflow for computer vision tasks, has tools for both annotation and auto-labeling. The four annotation tools in its marketplace listing are `annotation_batches_get`, `annotation_batches_list`, `annotation_jobs_create` and `annotations_save`. Auto-labeling has two tools, `autolabel_start` and `autolabel_job_get`. Only `annotations_save` begins with the plural "annotations"; the other three annotation tools begin with `annotation_`.